Yuki is writing a sync script for a career-coaching firm and keeps getting the function names wrong, since some seem singular and some plural. She wants the exact identifiers for creating, reading, editing and removing Zoom booking schedules.

The Zoom Scheduler API's schedules tag has five operations, as listed in the Scheduler reference of the Zoom plugin (a partner-built Claude plugin in anthropics/knowledge-work-plugins):

```
GET    /scheduler/schedules               list_schedules
POST   /scheduler/schedules               insert_schedule
GET    /scheduler/schedules/{scheduleId}  get_schedule
PATCH  /scheduler/schedules/{scheduleId}  patch_schedule
DELETE /scheduler/schedules/{scheduleId}  delete_schedules
```

Her confusion has a real cause. The operation IDs `insert_schedule`, `get_schedule` and `patch_schedule` are singular, while `list_schedules` and `delete_schedules` are plural, even though the delete call targets a single `{scheduleId}`. Yuki should copy the IDs exactly as shown.